**Custom audience mapping** is a setting on the **Advanced** tab of the Keycloak client for a self-hosted Claude Managed Agents deployment. When preparing the realm to accept workload authorization grants, the administrator adds a mapping from the deployment's identity provider to the realm's issuer URL. For a realm named `tickets`, that URL looks like `https://keycloak.example.com/realms/tickets`.